**One helper for attaching a container id**

*I want a single Go function that attaches a previous container id to the next Claude request. Some callers use Agent Skills, some don't. Same field for both?*

The field differs, so the helper has to branch on whether skills are in use. In the Anthropic Go SDK, a request with Agent Skills puts the id in `ID` on the `OfContainers` value, beside the same `Skills` list as before. A request without skills passes the id through `OfString`.

```go
func containerFor(id string, skills []anthropic.SkillParams) anthropic.MessageCreateParamsContainerUnion {
    if len(skills) > 0 {
        return anthropic.MessageCreateParamsContainerUnion{
            OfContainers: &anthropic.ContainerParams{ID: anthropic.String(id), Skills: skills},
        }
    }
    return anthropic.MessageCreateParamsContainerUnion{OfString: anthropic.String(id)}
}
```

Call it only with a non-empty id, since `response.Container.ID` is `""` when a response has no container.